**Q: I skipped a community skill that legal-builder-hub suggested last week. Am I right that it won't keep bringing that same one up?**

Yes. The related-skills-surfacer skill, which makes these suggestions in the legal-builder-hub plugin of Anthropic's claude-for-legal repository, tells Claude never to surface the same skill twice. Its reasoning is that a user who didn't install a skill the first time saw it and decided no. To keep to that frequency limit, dismissals are tracked in this file:

```
references/surfaced.json
```

The skill sums up the rule as one mention per skill, ever.